Developer advocate Sam published a benchmark page from Claude Code and shared it by public link. A coworker saw Sam's name in the header, while a friend outside the company saw `Content is user-generated and unverified.` Sam assumed something was broken.

Both views are expected for a Claude Code artifact, the live web page Claude Code publishes to claude.ai on Pro, Max, Ultra, Team, and Enterprise plans. Signed-in viewers in Sam's organization see Sam's name: in the page header of a public artifact, or in the title menu of an artifact shared within the organization.

Everyone else opening a public link sees Sam's username only when the artifact has been added to Sam's Claude profile. Without that step, the unverified notice appears in place of a name. Adding the benchmark artifact to the profile shows the friend Sam's username.